A game studio is choosing between the two hostings of Microsoft Foundry for a bug-triage agent. The agent searches crash logs, thinks about what it found and then searches again. The studio tested it with Claude Opus 5.6.

This pattern relies on interleaved thinking, Claude's reasoning between tool calls, and the Azure-hosted model list for it is shorter than the Anthropic-hosted one. Microsoft Foundry (hosted on Anthropic) lists several models for the Messages API that Microsoft Foundry (hosted on Azure) does not:

* Claude Fable 5.2, 5.1 and 5
* Claude Mythos 5.2, 5.1 and 5
* Claude Opus 5.6, 4.7 and 4.6
* Claude Sonnet 4.6

Keeping Claude Opus 5.6 therefore points the studio to Anthropic hosting. If Azure hosting is the priority, the agent can switch to a model on both lists, such as Claude Opus 5.5 or Claude Sonnet 5.6.